**Focus style: the three declarations**

The focus style of the Claude button in Claude Platform OAuth (beta) is one rule. `outline` draws a 2-pixel line in the text color, `outline-offset` sets it 2 pixels out from the button, and `box-shadow` adds a 2-pixel ring in the fill color. Changing the button's font size leaves these measurements as they are.

```css
.claude-button:focus-visible {
  outline: 2px solid var(--claude-button-text);
  outline-offset: 2px;
  box-shadow: 0 0 0 2px var(--claude-button-fill);
}
```